**Types of `content_block` in `content_block_start`**

The `content_block` field of a `content_block_start` event in a Claude Messages API stream holds one of twelve object types:

1. `TextBlock`
2. `ThinkingBlock`
3. `RedactedThinkingBlock`
4. `ToolUseBlock`
5. `ServerToolUseBlock`
6. `WebSearchToolResultBlock`
7. `WebFetchToolResultBlock`
8. `CodeExecutionToolResultBlock`
9. `BashCodeExecutionToolResultBlock`
10. `TextEditorCodeExecutionToolResultBlock`
11. `ToolSearchToolResultBlock`
12. `ContainerUploadBlock`

The event also has a numeric `index` field.